**Prompt or parameter: which one trims cost on trivial Claude Fable 5.2 turns?**

Use the parameter. The effort parameter controls thinking depth, with the levels `low`, `medium`, `high`, `xhigh`, and `max`, and the API default is `high`. When easy requests run slow or cost too much, pick a lower level for those turns. The prompt route is a habit from Claude Fable 5.1, which usually follows an instruction such as "answer directly without deliberating." In Anthropic's testing, Claude Fable 5.2 still thought at `medium` effort and above despite that kind of line. For long, multistep tasks, remember that Claude Fable 5.2 ends turns early more often at `low` and `medium`.